After an upgrade, the fields of Zoom's recording and BYOS (bring your own storage) endpoints may have changed, and ignoring those changes is a named risk. It applies to a Rivet app that handles session creation, listing and management, works with recording, BYOS and report endpoints, and responds to webhooks for sessions and recordings. The partner-built Zoom plugin in anthropics/knowledge-work-plugins covers this app in its rivet-sdk skill as the Video SDK API operations and recording workflow.